Prospects at a logistics startup pick demo slots through SavvyCal, and the head of sales keeps finding appointments with no deal on file, nobody assigned and a rep who walks in cold. He wants each new appointment to set those steps in motion.

The `meeting-booked` component of the Zapier for Sales plugin, listed on the Claude marketplace, acts on new bookings from Calendly, Chili Piper or SavvyCal through Zapier. It takes four actions. It creates or updates the deal in the CRM (customer relationship management system), assigns an owner, alerts Slack, and preps the rep with account context. Those match his gaps: the missing deal, the missing owner and the unprepared rep. Zapier for Sales can do this once from a chat or as an automation for every booked meeting.